Threshold compaction (beta) on the Claude Messages API follows a fixed order when it fires:

1. The API detects that input tokens have reached the trigger threshold configured for the request.
2. It generates a summary of the current conversation.
3. It creates a `compaction` block that contains the summary.
4. It continues the response, now working from the compacted context.

All four steps are carried out by the API on the server.